The path in a connector URL for an MCP tunnel in Claude Enterprise has to be the MCP server's final path, with its trailing slash if it has one. When the path is off, the server may reply with 301, 302, 307, or 308, and the tunnel's proxy returns that redirect unchanged. For example, if a request to `/mcp` is redirected to `/mcp/`, put `/mcp/` in the connector URL.